Building a conversational assistant in a Blazor app, and integrating a provider such as OpenAI, Azure OpenAI or Ollama, can be done with an AI-powered chat UI from DevExpress. That UI is DevExpress Blazor AI Chat (`DxAIChat`). In the Claude marketplace, the DevExpress Blazor Components plugin has a skill for generating and configuring it, and the skill is named `devexpress-blazor-ai-chat`.